A reviewer named Gustavo has to find out whether a vendor's MCP tool comes with an embedded interface and which domains and permissions that interface declares. Running the tool would place a real order, so he wants the answer without triggering it.

Tools that carry a UI widget are called MCP Apps, and the MCP Inspector CLI can probe their security posture with `--app-info`:

```bash
mcp-inspector --cli --transport http --server-url https://example.com/mcp \
  --method tools/call --tool-name <tool> --app-info --advertise-apps
```

Although the command names `tools/call`, the tool is never called. The `--advertise-apps` flag makes the CLI claim MCP Apps support, so that a server which shows app tools only to app-capable clients does not report no app.

The command prints one JSON line on stdout. It exits `0` if the tool has an app and `2` if it does not, so Gustavo can chain later steps with `&&` and they are skipped when no app exists.